**Q: Does it matter whether our Google Cloud setup is Anthropic managed or Google managed?**

*We're moving a legacy job that sets a thinking budget, and we haven't picked between the two yet.*

For this feature, no. Claude Models on Google Cloud lists extended thinking through the Messages API as available for Claude Opus 4.5 and Claude Haiku 4.5 under both Anthropic managed and Google managed. Extended thinking is the legacy setting in which a request passes `thinking.type: "enabled"` plus `budget_tokens`.

The same two models are available on Amazon Bedrock (bedrock-runtime), Claude Platform on AWS, and Microsoft Foundry hosted on Anthropic. On all five platforms, Claude Opus 4.6 and Claude Sonnet 4.6 are marked deprecated. Amazon Bedrock without bedrock-runtime and Azure-hosted Foundry list only Claude Haiku 4.5.